**Q: Eleven of our fourteen failures came off night shift, and my boss is ready to call it. I think that count tells us little until we know how many parts nights ran. Am I being too cautious?**

Your caution matches the root-cause-capa skill in Anthropic's Claude for Manufacturing plugin, which uses that very example: eleven of fourteen failures on night shift means nothing if night shift ran eighty percent of the parts. The skill requires the base rate, here the shift's share of parts run, to be stated alongside any cluster. It calls this the single most common way a clustering claim turns out to be nothing, and notes that computing it takes one extra division. Small numbers must also be reported as small: three failures split two-to-one across shifts is not a pattern.